While writing drag-and-drop support for a CAD automation agent, a developer wonders what to annotate the mouse-press handler with, since pressing the button seems to carry no data. They start drafting an empty type of their own. That is unnecessary with the beta computer toolset in the Claude Python and TypeScript SDKs. Four tools have no input fields: `screenshot`, `cursor_position`, `left_mouse_down`, and `left_mouse_up`. The SDK still supplies input types for them. Every computer tool input type comes from `anthropic.types.beta` in Python and from `@anthropic-ai/sdk/resources/beta` in TypeScript.

```python
from anthropic.types.beta import (
    BetaComputerCursorPositionInput,
    BetaComputerScreenshotInput,
)
```

```typescript
import type { BetaComputerScreenshotInput } from "@anthropic-ai/sdk/resources/beta";
```

The developer imports the matching type and uses it for the `input` parameter of the method on their `BetaAbstractComputerToolset20260801` subclass, with no fields to read from it.